**Q: Surely a Claude model's retirement date is the same no matter which cloud you reach it through?**

No. The deprecation and retirement statuses in Anthropic's Claude model catalog apply to four platforms: the Claude API, Claude Platform on AWS, Microsoft Foundry, and Claude Models on Google Cloud (Anthropic managed). Amazon Bedrock and Claude Models on Google Cloud (Google managed) set their own schedules, so those dates don't bind them.

Both AWS and Google Cloud appear on each side of that split, which means the cloud vendor's name alone doesn't settle the question. Check which offering you actually use. Claude Sonnet 4.5 shows the gap: its retirement date is Nov 30, 2026, yet Amazon Bedrock's `bedrock-runtime` still serves it.